Token count affects Claude API speed: the fewer tokens the model has to process and generate, the faster the response. Both the input prompt and the expected output should be minimized, provided performance stays high. Unnecessary details and redundant information are what to remove. Clarity has to survive the trimming, because Claude lacks context on the use case and might not make the intended inferences when instructions are unclear.